A data analyst saves a new credential for her chat bot, sends a test message, and gets nothing. Yesterday she changed who was allowed to message the bot, and that applied at once.

The two settings load differently in the Telegram plugin from Anthropic's claude-plugins-official repository. The plugin's server reads `.env`, the file holding `TELEGRAM_BOT_TOKEN`, only once at boot. A token change therefore needs a session restart or this Claude Code command:

```
/reload-plugins
```

The `/telegram:configure` skill tells Claude to say so after saving a token.

The access policy lives in `access.json`, which is re-read on every inbound message. Policy changes made via `/telegram:access`, such as `/telegram:access policy allowlist`, take effect immediately with no restart. The analyst needs to reload or restart before the server picks up the new token.